An engineering director assumes that changing the model behind a live product always means a drawn-out migration, and asks whether anyone has moved faster. Augment Code says it did. Co-founder Scott Dietzen, quoted in Anthropic's case study on Augment, said, “We switched our production site to Claude in a weekend based on the quality.” His reason was his view of the model itself: “Sonnet has abilities beyond other code models.” Sonnet is a Claude model; the quotation gives no version number. Augment, which builds development tools for complex enterprise codebases, runs Claude on Google Cloud and selected it after testing multiple models. The comparison with other code models is Dietzen's judgment, and the weekend timeline describes Augment's own switch.